The rule for a failed test in a Keycloak realm that accepts self-hosted Claude Managed Agents grants has two steps. First, fix the check that failed. Second, repeat every test, including those that had already passed. The realm's tests include the role removals, the mapper URL change, the **Custom audience mapping** change, and the executor claim name change.